Priya is in-house counsel at a manufacturer, and a supplier dispute has left her with a folder of emails, letters and notices. Her general counsel asks a simple question: what happened when?

The chronology skill in the litigation-legal plugin, part of Anthropic's GitHub repository anthropics/claude-for-legal, is written for that request. It builds a new litigation chronology, or updates an existing one, from the document sources declared in the plugin's configuration and from files the user uploads. The skill pulls out dated events, removes duplicates, and tags each event by significance according to the matter theory, meaning the case theory recorded for that matter.

It is meant for requests to build a timeline from a production or a matter file, including phrasings such as "chron from the production" or "what happened when". Like every output of the plugin, the result is a draft for attorney review.